Some Claude Fable 5.2 behaviors differ from Claude Fable 5.1 without any code change. For example, in Anthropic's testing a prompt line asking for less thinking didn't stop Claude Fable 5.2 from thinking at `medium` effort and above. After migrating, run your evals again on `claude-fable-5-2` and compare results across effort levels, starting from the default, `high`. That comparison across levels of the effort parameter, the control for thinking depth, is called an effort sweep.